**Thirty seconds into a pause, the user writes**

The tests are unfinished and the application has left Claude's `wait` call unanswered for 30 seconds when a user message comes in. Under async tools on the Claude Messages API, the application stops holding and replies. Because a call remains running, it follows Anthropic's recommendation and extends the usual wording with one space and an instruction:

```json
{ "type": "tool_result", "tool_use_id": "toolu_02", "content": "No news. The wait ended after 30 seconds. If a message from the user follows that you have not answered and it needs a tool call, make that call now. Otherwise write your reply in a response with no call, even if you can only say that the work is still running. Do not call wait in that response." }
```